Inference, APIs, SDKs, billing, integrations, infrastructure and apps made up an engineering surface that traditional workflows could not cover quickly enough at the speech-AI company Deepgram. Alongside that pressure came a competitive one: rivals and still-unknown startups were building AI-native while code generation costs approached zero, in the view of the company's VP of Engineering. That executive, Kris Efland, put the stakes this way in Anthropic's case study: "If we don't ship it, someone else does, and customers follow whoever ships."